Unless Rosetta or FoldX is available, the numbers describing a designed binder's interface count as uncalibrated. They are interface hydrophobic fraction, buried unsatisfied polar atoms, H-bonds/salt bridges, shape complementarity and buried SASA, and the positive control's values appear directly beside those of the designs. The dossier template of the binder-gauntlet skill, published in Anthropic's life-sciences GitHub repository, groups them under the title Interface metrics.